Absence is the only signal that a server-side call in a Claude Messages API response is still pending. Take the call's `id` and look for a result block that repeats it in `tool_use_id`; for web search, that block is `web_search_tool_result`. A match means the tool ran. Finding none means you are looking at a waiting call, which will be either a `server_tool_use` block or an `mcp_tool_use` block.